**Events and tasks in the BusyCal plugin for Claude: a comparison of tools**

The BusyCal plugin, found in the Claude marketplace at claude.com/marketplace/plugins/busycal, lets Claude manage calendars, events, tasks and availability in BusyCal. Many of its tools (the named actions that Claude can call) come in matching pairs, one for events and one for tasks.

| Action | Events | Tasks |
|---|---|---|
| Search | `query_events` | `query_tasks` |
| Create | `create_event` | `create_task` |
| Update | `update_event` | `update_task` |
| Delete | `delete_event` | `delete_task` |

Outside these four pairs, the two kinds of item differ. Events have one further tool, `move_event`. Tasks have three: `defer_task`, `complete_task` and `uncomplete_task`. Counting only the tools that change an existing item, events therefore have three (`update_event`, `move_event`, `delete_event`) and tasks have five (`update_task`, `defer_task`, `complete_task`, `uncomplete_task`, `delete_task`).

Several tools are named for neither events nor tasks and use the general word "item". Two of these add to the calendar: `create_natural_language_item` and `duplicate_item`. Together with `create_event` and `create_task`, they make up the plugin's four creation tools. Three others are for finding and viewing: `query_items`, `selected_items` and `open_item`.

Browsing also extends to accounts and calendars themselves, through `list_accounts` and `list_calendars`.